**Keeping one conversation out of Claude's improvement data**

A Claude Free, Pro or Max user may be happy to let Anthropic improve Claude with most of their conversations while wanting a particular one left out. Switching off Model Improvement in Privacy Settings is not required for that, since one type of chat is not used to improve Claude even when the setting is enabled. That type is the Incognito chat.